**What should go in the source and title fields?**

*First RAG project on the Claude API. For my `search_result` blocks I've been using temporary links as sources and titles like "Result 1". Does it matter?*

It matters, because each citation carries the source and title that you supplied. For `source`, choose clear, permanent URLs, and stick to one source format throughout your application. For `title`, write something descriptive that accurately reflects what the result contains: "Pricing Plans" tells a reader what was cited, while "Result 1" doesn't. Keep the formatting consistent from one result to the next as well. A well-formed pair looks like this:

```json
"source": "https://docs.company.com/pricing",
"title": "Pricing Plans"
```